**Code review: raw HTTP client for Claude Managed Agents**

The pull request adds a client that calls Claude Managed Agents, Anthropic's managed agent harness, over raw HTTP on the Claude API. It plans an Amazon Bedrock deployment later.

**Comment 1: the beta header is missing.** Managed Agents is in beta, and each request to one of its endpoints needs a beta header. Add this line:

```
anthropic-beta: managed-agents-2026-04-01
```

The SDK and the `ant` CLI set the header automatically, but raw requests must send it. If a particular feature's documentation gives different header instructions, follow those.

**Comment 2: the model allowlist is too short.** The config accepts only `claude-opus-4-8`. Managed Agents supports twenty models:

- Fable: `claude-fable-5-2`, `claude-fable-5-1`, `claude-fable-5`
- Mythos: `claude-mythos-5-2`, `claude-mythos-5-1`, `claude-mythos-5`, `claude-mythos-preview`
- Opus: `claude-opus-5-6`, `claude-opus-5-5`, `claude-opus-5`, `claude-opus-4-8`, `claude-opus-4-7`, `claude-opus-4-6`, `claude-opus-4-5-20251101`
- Sonnet: `claude-sonnet-5-6`, `claude-sonnet-5-5`, `claude-sonnet-5`, `claude-sonnet-4-6`
- Haiku: `claude-haiku-5-5`, `claude-haiku-4-5-20251001`

Copy the identifiers exactly. Two of them end in a date.

**Comment 3: the description assumes Bedrock will behave identically.** Managed Agents is offered in beta on the Claude API, Amazon Bedrock, Claude Platform on AWS and Claude Models on Google Cloud (Anthropic managed). On those three cloud platforms, some features and session behavior differ from the Claude API. Please read the Bedrock differences before promising a drop-in port, and reword the description until then.